**Review: a token dashboard built on Claude OpenTelemetry spans**

The proposed dashboard logic for Claude API traffic, in pseudocode, where a span is one step of a trace:

```text
for every span:
  total += gen_ai.usage.input_tokens
  total += gen_ai.usage.output_tokens
  total += prompt cache read and write attributes
```

**Problem 1: it sums over all spans.** A single request can report its tokens on several spans, so this loop counts the same tokens repeatedly. Among spans from the API, restrict the sum to `anthropic.model_request`, `anthropic.compaction`, and `anthropic.session.outcome_evaluation`.

**Problem 2: SDK spans need a condition.** An `anthropic.messages.create` span of kind `CLIENT`, emitted by the Anthropic SDK, belongs in the total only when its request has no API spans. When the API compacts that request's context, two more attributes on the client span must be added.

**Problem 3: cache tokens are doubled.** `gen_ai.usage.input_tokens` already contains tokens read from and written to the prompt cache. Delete the third line.

**Problem 4: no deduplication.** A retried delivery, for example, can bring the same span twice. Unless the observability platform removes duplicates, key on trace ID plus span ID.

Revised pseudocode:

```text
for each unique (trace ID, span ID):
  if name in [anthropic.model_request,
              anthropic.compaction,
              anthropic.session.outcome_evaluation]:
    total += gen_ai.usage.input_tokens + gen_ai.usage.output_tokens
  else if name == anthropic.messages.create
          and kind == CLIENT
          and the request has no API spans:
    total += gen_ai.usage.input_tokens + gen_ai.usage.output_tokens
    if the API compacted the context:
      total += anthropic.usage.compaction.input_tokens
      total += anthropic.usage.compaction.output_tokens
```